**`events.send` needs no pause in tool activity**

`events.send` posts events to a Claude Managed Agents session; in the Python SDK the full call is `client.beta.sessions.events.send(session.id, events=[...])`. For a chat client on a session created with async tools, it is called for each user message the moment the message is entered, including while tool calls are still open. The agent in such a session can keep working and answer messages while calls run. To make prompt sending possible, the client reads the user's input outside the loop that reads the event stream.